**Q: How do I allow an exception for a floating package in the scan-plugins pin check?**

Use a waiver file. The static pin check in the scan-plugins action (anthropics/claude-plugins-community) flags MCP servers that launch through a package-manager runner such as `npx` with a floating spec like `@latest`. Exceptions to it are package-grained waivers kept in a repo-local file, which you pass through the `launch-shape-waivers` input. The line format for that file is given in the action's `action.yml`. Waiving part of an entry is not enough: every floating spec of the entry must match an adjudicated prefix in the file, or the finding stands. If an entry has two floating specs and only one matches, the entry is still reported.